A new finance controller at a catering company inherits three years of signed supplier agreements stored in PandaDoc. She needs one table showing who each agreement is with, when it runs, what it is worth and which terms were bargained over. Opening every file by hand would take days.

The `pandadoc-contract-register` skill, part of the PandaDoc plugin in the Claude marketplace, builds such a register of signed contracts. It records key terms for each one: the counterparty (the other side of the agreement), dates, value and negotiated provisions.

The values come from PandaDoc's extracted metadata, meaning data drawn out of the documents. The skill labels how confident each value is. The controller can use those labels to decide which entries to compare against the signed contract itself.